Before approving a new tool for her revenue team, Helen, an operations manager at a staffing agency, wants two answers: which everyday jobs it helps with, and what is claimed about how it handles the team's customer data.

For the HubSpot integration for Claude, the listing in the Claude marketplace speaks to both. It says the integration is useful for four jobs: pre-call prep, pipeline reviews, campaign attribution and full account visibility. It also describes the integration in three terms: "Permission-aware, real-time, secure." Those descriptions are the listing's own statements. Helen can match the four jobs to her staff, with pre-call prep for reps about to phone a client, pipeline reviews for managers, campaign attribution for marketers, and full account visibility for those who own client accounts.